`anthropic.claude-opus-5-5` is an example of a model ID for Claude in Amazon Bedrock on the `bedrock-mantle` endpoint. It goes in the model field of a Messages API request, and the string stays the same across cURL, Python, TypeScript, C# and Go. In a cURL request body it looks like this:

```json
{
  "model": "anthropic.claude-opus-5-5",
  "max_tokens": 1024,
  "messages": [
    {"role": "user", "content": "Hello, Claude"}
  ]
}
```

The AWS account needs Amazon Bedrock model access enabled for the Claude models that it uses.